During a rehearsal, a theatre's lighting assistant dies with a stack trace. The cue previewer, a custom tool that takes minutes, couldn't start because a fixture file was missing, and the exception took the whole program down.

The assistant uses async tools on the Claude Messages API: it answers a slow call with a `tool_result` whose `status` is `"running"` and sends the real result afterwards. In such a loop, one tool's error shouldn't end everything. Catch the error and answer that call with a `failed` result. The rule applies both to a slow tool that can't start and to a quick tool that fails.

Anthropic's sample Python async tool loop already does this. The developer, however, started from a program in the tutorial "Build an async tool loop", and those programs leave the step to you for your own tools.